Custom Claude for iOS widgets, the Home Screen widgets Claude builds in a chat (beta on the Pro, Max, and Ultra plans), come back when you open the Claude app after signing in again, reinstalling the app, or moving to a new device. What you entered in them, such as counts, streaks, and lists, is gone. You may need to add the widgets to the Home Screen again and tap "Allow" again.